**Handling a beta system message that has no content (Claude API: TypeScript, C#, Java)**

A function that walks over a beta conversation can meet a system message with no content at all, and under API version `2026-10-21` the SDK types reflect that. In TypeScript (`@anthropic-ai/sdk` v1), check for `undefined` before using a `BetaMessageParam`'s `content`. C# v13 code needs a `null` check on `BetaMessageParam.Content`. Java v3 beta code unwraps the `Optional<BetaMessageContentParam>` that `content()` gives back. Only the beta Java method has that wrapper; the non-beta one hands over a `MessageContentParam` directly.